**Decision guide: effort, task budgets or the advisor tool**

Two programs in the Building blocks code-along (`anthropics/cwc-workshops`) cover options to consider around the choice of model on the Claude developer platform.

**If you are about to switch models, try effort first.** The Building blocks README calls effort "the dial to reach for before you reach for a different model." Effort is generally available. The program `05_effort.py` keeps the model fixed and sends one prompt with five planted mistakes at `low` and again at `high`. Compare the seconds and output tokens on each header line, and check whether `low` missed anything on your run. For a second comparison, change `LEVELS` to `("medium", "xhigh")`.

**If the unit of work is a whole agent loop, look at task budgets.** The README presents them as the same idea as effort at the scale of the loop. They are in beta (`task-budgets-2026-03-13`), and a comment at the bottom of `05_effort.py` shows them.

**If the task has a judgment call, consider the advisor tool.** This server tool, in beta as `advisor-tool-2026-03-01`, lets the model on the request (the executor) consult an advisor model mid-turn in the same request. In `04_advisor.py`, Haiku 5.5 consults an `advisor` backed by Opus 5.5 and then writes the plan itself. Two conditions apply:

- The executor has to sit at or below the advisor. The README suggests setting `EXECUTOR` to `claude-sonnet-5-5` as an alternative.
- The advice returns as an `advisor_redacted_result` block. On the 5.5 models it is encrypted, only the executor can read it, and your code passes the block back unchanged.

The last lines printed by `04_advisor.py` show what each model billed.